Every week, a veterinary clinic's receptionist, Diego, has to write a short pet-care article, fix the opening hours page and keep the photos in order on the clinic's WordPress site. He asks a colleague which tool for Claude deals with posts, pages and images.

The answer is wp-content, one of the three components of the Wordpress MCP plugin in the Claude marketplace. It manages WordPress content through the MCP Adapter. The plugin's listing says to use wp-content when the user asks to "create a post", "edit a page", "publish content", "update my WordPress site", "draft a blog post" or "manage media".

Diego's tasks map onto these directly. The article is a request to draft a blog post and then publish content, the hours fix is editing a page, and the photos come under managing media.